**Q: I assumed Adspirer Marketing Analytics only handled Google and Meta ads. We also spend on TikTok and Walmart, so is it no use to us?**

That assumption is mistaken. The Adspirer Marketing Analytics plugin for Claude reports across eight ad platforms: Google, Meta, TikTok, LinkedIn, Amazon, Microsoft, ChatGPT and Walmart Ads. Both TikTok and Walmart are on the list. The metrics it reports are spend, clicks, conversions, CPA (cost per acquisition) and ROAS (return on ad spend), and it offers a blended cross-channel view that combines the platforms. Beyond the ad platforms, the plugin also covers Google Analytics 4, Search Console and Tag Manager.